**Q: My Sentry MCP server needs OAuth. I figured I had to open Claude Code and go through the `/mcp` panel every time. Is that right? And how do I sign out?**

The panel isn't required. `claude mcp login <name>` runs the OAuth flow for a Model Context Protocol (MCP) server you've already configured, directly from the command line. It supports HTTP servers, SSE servers, and claude.ai connector servers. To sign out, `claude mcp logout <name>` clears the OAuth credentials Claude Code has stored for that server:

```bash
claude mcp login sentry
claude mcp logout sentry
```